**Confirm coverage first, then send the request**

One model on Claude Models on Google Cloud (Anthropic managed) comes with a step to take before the first call, and the step concerns only organizations that hold a zero data retention (ZDR) arrangement. Those organizations should verify that their arrangement covers the model and should not simply assume it does. The model in question is Claude Opus 5.6, requested with the ID `claude-opus-5-6`.